**Install commands in `CLAUDE.md` for Claude Tag**

`CLAUDE.md` is also where install commands go for tools that Claude Tag's sandbox lacks. The sandbox, the isolated environment each Slack session runs in, ships with a standard set of preinstalled tools. If a GitHub repository depends on something outside that set, such as a language runtime or a database client, list the commands in the repository's `CLAUDE.md`, and Claude runs them when its work needs them.